Omar looks after a set of remote build servers and installs all software on them by hand. Developers connect to these servers from the desktop app to run coding sessions. One morning two developers whose laptops had just updated reported that their remote sessions wouldn't start.

Claude Desktop v20.24353.0, released on 2027-01-05, changed the Claude Code version that SSH hosts need to 2.1.359. An SSH host here is a remote machine that Code sessions in Claude Desktop connect to over SSH. Administrators who install Claude Code on their SSH hosts themselves had to add 2.1.359 before computers updated, and until they did, sessions on those hosts might not start.

Omar's fix is to add Claude Code 2.1.359 to each build server, ideally before the rest of the team's computers move to v20.24353.0.